**Name or ID in the marketplace update URL?**

*Our marketplace is called engineering-tools. Do I put that name at the end of the URL?*

Use the ID instead of the name. In `POST /v1/organizations/plugin_marketplaces/{marketplace_id}`, the Plugins API's Update Plugin Marketplace endpoint, the path parameter `marketplace_id` is a string holding the plugin marketplace's ID. These IDs begin with the prefix `marketplace_`, as in `marketplace_01HxQ3v9KpZ2mTn8RwLc4Ys7`. With that ID, the full URL is:

```
https://api.anthropic.com/v1/organizations/plugin_marketplaces/marketplace_01HxQ3v9KpZ2mTn8RwLc4Ys7
```

The ID must belong to one of the organization's own marketplaces, because a member's personal marketplace yields a 403. The Plugins API serves Claude Enterprise organizations only, and not those with HIPAA readiness enabled.